**Not approved** is the status a Linked billing app (Claude Platform OAuth, beta) gets when Anthropic has reviewed it and declined. At that point you can't publish the app again yourself. Testing carries on as it did during the review: test users, the people you named as allowed to link, keep their connections, and you can go on adding and removing entries on the **Test users** list.